**Q: I validate inputs inside my MCP handlers already. What does tightening the parameter schemas buy me, and what does it look like?**

Tight schemas prevent bad calls, according to the tool-design reference in the `build-mcp-server` skill (`mcp-server-dev` plugin). It says every constraint you express in the schema is one fewer thing that can go wrong at runtime. It suggests these replacements:

- For an ID, use a regex such as `z.string().regex(/^usr_[a-z0-9]{12}$/)` instead of a bare `z.string()`.
- For a limit, use `z.number().int().min(1).max(100).default(20)` instead of `z.number()`.
- For a choice among fixed values, use `z.enum(["open", "closed", "all"])` instead of `z.string()`.

Each version states the accepted format, range or set of values in the schema itself, which lands directly in Claude's context.